A publishing house limits which network addresses may reach its Claude Enterprise organization. Its early-access link between Claude and a manuscript catalog has always run from a server that nobody added to that list, and it works. The developer planning the migration expects the new install to behave the same way.

It won't, because the two kinds of MCP tunnel token are treated differently. The organization's IP allowlist doesn't limit where a research preview tunnel's token works, which explains why the old server never needed listing. The allowlist does apply to connect tokens, the tokens that have their own **Connect tokens** section on the page of a tunnel running release 3.0.0 or later.

An install that uses a connect token therefore needs an allowlist entry. The developer should check the IP allowlist before migrating the research preview tunnel.